**Claude availability in North and West Africa**

Claude is accessible in nineteen countries of North and West Africa: Algeria, Benin, Burkina Faso, Cabo Verde, Côte d'Ivoire, Egypt, Gambia, Ghana, Guinea, Guinea-Bissau, Liberia, Mauritania, Morocco, Niger, Nigeria, Senegal, Sierra Leone, Togo and Tunisia. The Claude Help Center's list of supported locations for Anthropic's assistant includes each of these.